**Q: My company wants to roll Claude out to every department, but we don't have the in-house experience. Is there somewhere I can find outside firms that do this?**

Yes. The Claude marketplace has a Service partners page at claude.com/marketplace/service-partners. It is a directory of certified experts that an organization can bring in to roll Claude out across the whole business, and its full list contains 420 partners. Each entry gives the firm's name, a short description of what it does and a label for its partner tier. The listed firms include large consultancies such as Accenture and Deloitte as well as software development companies such as Accedia and 28Stone Consulting.